**Reporting one Claude Code session's usage under a claude.ai Project**

A developer who wants this session's Claude Code usage grouped under a particular claude.ai Project in the organization's usage reports can set it from inside the session. Copy the Project's address or ID and pass it to the slash command `/project`, as in `/project https://claude.ai/project/4b1d7e2a-9c3f-4e8a-b6d1-2f5a7c9e0b13`. To check the current Project, run the bare command:

```text
/project
```

This works from v2.1.345, on Enterprise plans whose data and compliance setup allows it, with feature-flag fetching and in sessions that qualify to send a Project.